A client that watches only the session-level event stream of a Claude Managed Agents multiagent session still sees when a subagent needs its input. In this beta feature, that stream is called the primary thread, and subagents run in separate session threads. Events asking for tool call permission or a custom tool result get cross-posted from the subagent's thread to the primary one. To learn which thread is asking, read the event's `session_thread_id` field.